**Q: As I understand it, the wealth projection in the Claude for Financial Advisors drift report is the analytics platform's simulation, and it only shows up if I said yes to it. True?**

True on both counts. Further reads, in the portfolio-rebalance-review skill's drift-analysis template, holds only reads the advisor accepted, each presented as the platform's own finding and never Claude's. Three are possible: thematic/factor exposure, concentration and flagged issues, and wealth projection. Fund-health flags from the concentration read go on the Fund health line under Current Allocation, marked †.

The projection gives the platform's percentile bands, nominal and real, over the horizon it used. It is a hypothetical range simulated from forward assumptions, not a forecast or a plan result.